# Pull Request Description: Progress Output and Safer Tool Replies

This change updates our Python command-line client for Claude Managed Agents (beta). The client follows workflow runs, which are background executions of programs that the agent writes to coordinate many agents.

**1. Send after the stream opens.** The message now goes out inside the `with` block; before, it was sent above it.

```python
with client.beta.sessions.events.stream(session_id) as stream:
    client.beta.sessions.events.send(session_id, events=[
        {"type": "user.message", "content": [{"type": "text", "text": prompt}]},
    ])
    for event in stream:
        match event.type:
            ...
```

**2. Print progress.** Three new cases cover it. `workflow_run.created` provides `workflow_run_id`, `name`, and `phases`, each phase having an `id` and a `name`. `workflow_run.phase_started` provides `workflow_run_phase_id`. `workflow_run.status_ended` provides `result.type`. Names are stored per run and phase, and the ID is the fallback because the API doesn't guarantee that it appears in `phases`.

```python
case "workflow_run.phase_started":
    phase_id = event.workflow_run_phase_id
    key = (event.workflow_run_id, phase_id)
    print(f"  Phase: {phase_names.get(key, phase_id)}")
```

**3. Survive a refused reply.** The server can reject a custom tool result that comes late. The `agent.custom_tool_use` case is now wrapped so that the refusal is logged and reading continues. `answer_call` is our helper that confirms, runs, and replies.

```python
case "agent.custom_tool_use":
    try:
        answer_call(event)
    except anthropic.BadRequestError as error:
        print(f"  Answer to {event.name} refused: {error.message}")
```

**Known issues, not fixed here.** The loop still handles one call at a time and blocks on the approval prompt. While someone is deciding, other tool calls go unanswered. A call can also close during the prompt, for example after an interrupt or when the server archives its thread, and in that case our loop still runs the tool. Reviewers should weigh both before enabling tools with side effects.